A developer at a recipe-publishing site was about to write a small web server to expose SPIRE's token signing keys, so that Anthropic could verify workloads calling the Claude API.

The SPIRE OIDC Discovery Provider already does this for Workload Identity Federation in `discovery` mode. It is a standalone helper, not part of a default SPIRE install, and it serves the OIDC discovery document and the JSON Web Key Set (JWKS) over HTTPS. TLS is terminated either by its built-in ACME support or by a load balancer placed in front. This `oidc-discovery-provider.conf` uses ACME:

```text
domains = ["oidc-discovery.prod.example.com"]

server_api {
    address = "unix:///run/spire/sockets/private/api.sock"
}

acme {
    email        = "platform@example.com"
    tos_accepted = true
}
```

The hostname under `domains` must be the same one used in SPIRE Server's `jwt_issuer`. With `server_api`, the provider must be able to reach SPIRE Server's API socket.